A restaurant general manager doubts that paying for legal advice before a dismissal meeting is worthwhile. His plan is to call a lawyer only if the former employee makes a claim.

The termination-review skill in Anthropic's employment-legal plugin takes the opposite position. In the message it shows users configured as Non-lawyer, it asserts: "Employment is one of the practice areas where a short consult before the termination meeting consistently outvalues a post-termination claim defense."

That is the skill's own claim, and it follows from its view that wrongful-termination, discrimination, retaliation and wage-law claims trace back to how the decision is structured. If the manager says no attorney has reviewed the termination, Claude gives him a brief for the consult and points him to his professional regulator's referral service, such as the state bar in the US.